A QA engineer, Sofia, relies on a locally launched test-runner tool that Claude calls during sessions. She wants both Claude and the tool working on the same isolated copy of her Git repository, but in Claude Desktop the tool keeps starting in her original folder.

The tool is a stdio MCP server. When **Worktree** is on in the Claude Desktop Code tab, the session runs in a Git worktree, an isolated copy of the project, while stdio MCP servers from `.mcp.json`, `~/.claude.json`, and plugins start in the main checkout. Some sessions are exceptions, such as an SSH session opened on a subfolder of the repository.

To run the servers in a worktree, Sofia starts the Claude Code session from her terminal instead:

```bash
claude --worktree
```

Each server's `CLAUDE_PROJECT_DIR` variable points at the folder it starts in.